An empty `/workspace` after the log line `cannot be used as it is` is expected in the claude-quickstarts `openshell-policy/` demo. The old sandbox, reused or stopped, either fell outside the signed ceiling or was locked down by a stop, so its replacement starts from a newly proved policy. A refused session whose sandbox survives is a different case. A missing or timed-out `openshell-prover` yields `error` or `inconclusive`; an unprovable rule, usually hand-approved, yields `unsupported` and is cleared with `openshell policy update` or by deleting the sandbox, `/workspace` included. Nothing ran, because `verify-sandbox` got no verdict.